# Decision guide: do you need to turn on task tracking in Claude Code?

Claude Code's task-tracking tools let Claude keep a task list while it works. They are the four Task tools, `TaskCreate`, `TaskGet`, `TaskUpdate`, and `TaskList`, plus `TodoWrite`, which takes their place when `CLAUDE_CODE_ENABLE_TASKS=0` is set.

**Step 1: check whether you already have them.**

| Your situation | Default |
| :- | :- |
| Opus 4.7, Sonnet 4.6, Haiku 4.5, or an earlier model | On |
| Background session or cloud session, any model | On |
| Any other case, including a model ID that Claude Code doesn't recognize, such as a custom name served through an LLM gateway | Off until you opt in |

While the tools are off, Claude adds nothing to the task list.

**Step 2: decide whether you want them.** On models later than Opus 4.7, Sonnet 4.6, and Haiku 4.5, Claude keeps track of multi-step work without a written checklist. The tools' definitions and reminders also consume context. Opt in when you want a task list despite that cost.

**Step 3: pick one way to opt in.**

Set the environment variable before Claude Code starts:

```bash
CLAUDE_CODE_ENABLE_TODO_TOOLS=1 claude
```

Or name one of the tools in `--allowedTools`:

```bash
claude --allowedTools TaskCreate
```

A third route is listing the tools in `--tools`. That flag restricts the session's built-in tools to the ones it names, so include the other built-in tools you use as well. If you build with the Agent SDK, its `allowedTools` and `tools` options behave the same way as these two flags.